**Can Claude's Engineering plugin look over a PR?**

Yes. Code review is one of the uses named on the Engineering plugin's page in the Claude plugin marketplace. The example prompt given there is:

"Review this pull request and flag potential issues with error handling and performance"

That sample asks for two things: a review of the pull request, and flags on potential issues in two named areas, error handling and performance. Code review sits alongside standups, architecture decisions, incident response, and technical documentation among the workflows that the listing says Engineering streamlines.